**Why `"25.00"` fails as an agent spend cap**

Typing `"25.00"` to limit a Claude Managed Agents session (beta) to twenty-five dollars does not work, because decimal forms are refused. The platform expects whole US cents, which makes the correct value `"2500"`. Zero is not allowed, nor are leading zeros. The digits travel in a string instead of a number so that no float rounding can ever touch them. In Python, the field holding this value is `amount` within the budget's `max_list_cost`:

```python
budget={
    "type": "limit",
    "max_list_cost": {"amount": "2500", "currency": "USD"},
}
```